Scheduled deployments suit repeating jobs, a nightly report for instance, on self-hosted Claude Managed Agents, which you request through your Anthropic account team. The server starts the agent at the times you set, opening a new session for each run, so you maintain no scheduler yourself. The feature is unavailable where your own authorization service has replaced the built-in roles: existing deployments stop without an alert, and a scheduler such as cron must start each session.